**`code nested too deep to scan: more than 2000 scopes`**

Claude Code gives this reason when a file in a mod's hooks module nests scopes more than 2,000 deep. Scopes include functions, blocks and loops. The full line starts with the mod's name, then `hooks module did not load:`, the file, and this text. Running `claude plugin validate` on the mod reports the same reason without starting a session. Rewrite the code so its scopes nest less deeply.